"Just post the legal memo to the all-company list," a sales director tells Elena, the in-house lawyer. She knows that a confidentiality label at the top of a memo does little once everyone has a copy.

The launch-review skill in the product-legal plugin of Anthropic's claude-for-legal repository has a destination check that runs before output is produced. If the user names a destination, Claude is to ask whether it lies inside the privilege circle, the group within which legal protection holds. The skill holds that public channels, company-wide lists, counterparties or opposing counsel, vendors, and clients (for work product) waive the protection. When the destination looks outside the circle, Claude is told to flag it and offer a privileged version for legal only, a sanitized version for the broader channel, or both. It must not silently apply a privileged header and then help paste the text somewhere the header won't protect it.